**What stops junk entries from flooding the MCP Registry?**

Three mechanisms work together in the MCP Registry, the official metadata repository for publicly accessible Model Context Protocol (MCP) servers, which is in preview:

- **Namespace authentication requirements.** Publishers must prove that they own their namespace, the prefix of a server name like `com.example/server`, through GitHub, DNS or HTTP challenges.
- **Character limits and validation.** Free-form fields have strict character limits and regex validation.
- **Manual takedown.** Registry maintainers can remove spam or malicious servers by hand, and the Moderation Policy details what content is removed.

Stricter rate limiting, AI-based spam detection and community reporting are under consideration for the future and are not among the current mechanisms.